**I want to hardcode a map of Claude models to Bedrock prefixes. Is the set of prefixes fixed once a model launches?**

It isn't fixed. AWS adds inference profile prefixes (the `global`, `us`, `eu`, `jp` or `au` at the front of a model ID, which sets routing) over a Claude model's life. For that reason, Anthropic's table of Amazon Bedrock prefixes can differ from AWS's Anthropic model cards, and a hardcoded map can fall behind.

The AWS cards list each model's inference profile IDs and the regions where each one works, which makes them the place to check your map. You can also print the IDs callable from a given region with the AWS CLI, replacing `us-west-2` with your region:

```bash
aws bedrock list-inference-profiles --region us-west-2
```